An organization owner at a city planning department wants to know that what she changes centrally will really show up on developers' terminals. So far she has only seen that the login works.

Claude for Government keeps an organization's Claude Code settings on the **Config** page, and a small live change is the way to test delivery. The Claude Code command-line tool is in early access there, and only a gateway sign-in delivers the organization's settings to it.

She uses a test organization and follows three steps. First, she changes one visible setting under **Claude Code** on the **Config** page for that organization. Next, a member of the test organization starts a new Claude Code session on the trial device that has the managed settings. Finally, they confirm that the change took effect in that session. This check is done before the wider rollout.